A script that reads its API key from a variable such as `NOTION_API_KEY` can run in a Claude Managed Agents sandbox with the key stored in a vault, the platform's credential store. Put the variable's name in `secret_name` and the actual key in `secret_value`, then nest both under `auth` next to `networking` and, if you want it, `injection_location`. The label, `display_name`, goes outside `auth`. The sandbox holds an opaque placeholder, and the real key replaces it as the request leaves. This depends on Anthropic-managed egress, which rules out self-hosted sandboxes. The `auth.type` for such a credential is `"environment_variable"`.